**`page`, `limit` and `next_page` working together on user preferences**

`page` carries the previous response's `next_page` token, unchanged, on the Claude Compliance API's user preferences endpoint (beta, Claude Enterprise only). `limit` defaults to 20 and tops out at 100. Every request must repeat the same `include_unset` and `user_ids[]` values, or it returns 400 Bad Request. The list is finished when `next_page` is `null`, which coincides with `has_more` being `false`; a short or empty page proves nothing. In this follow-up request, `$NEXT_PAGE` holds the token:

```bash
curl --fail-with-body -sS -G \
  "https://api.anthropic.com/v1/compliance/organizations/91012d09-e48b-438e-a489-1bebfd8fa6f9/user_preferences" \
  -H "x-api-key: $ANTHROPIC_COMPLIANCE_ACCESS_KEY" \
  -H "anthropic-version: 2026-10-21" \
  --data-urlencode "include_unset=true" \
  --data-urlencode "limit=100" \
  --data-urlencode "page=$NEXT_PAGE"
```